**The Skills Over MCP Working Group: purpose and origin**

Agent skills are rich, structured instructions for agent workflows. Within the Model Context Protocol (MCP) community, the Skills Over MCP Working Group defines three things about them: how they are discovered through MCP, how they are distributed through MCP, and how they are consumed through MCP.

The group grew out of an unsettled debate. SEP-2076, a proposal titled "Agent Skills as a First-Class MCP Primitive", prompted discussion that left questions open. One was whether the primitives MCP already had were sufficient for skills. Another was which conventions ought to be standardized. Native support for skills in host applications showed that demand was strong, and the working group emerged from that discussion.

Its output comes in three kinds: specification extensions, reference implementations, and coordination artifacts. The breadth follows from the problem. A solution for carrying skills over MCP touches four areas, namely the protocol specification, the registry schema, SDK implementations, and the behavior of clients.

A different proposal, SEP-2640, is the one named Skills Extension. Its status is Final, and it was merged on September 13, 2026. The two numbers are easy to confuse: SEP-2076 is where the discussion began, and SEP-2640 is the finalized Skills Extension. With the extension published, the working group's current work has three focuses: supporting implementations, interoperability, and the evolution of the published extension.